A developer keeps rewording the explanations attached to his app's tools. Looking at last week's traces, he can't remember which wording was live, so he keeps a dated spreadsheet.

OpenTelemetry tool spans from the Anthropic SDK record it for him. `gen_ai.tool.description` holds the description from the tool definition, and it is absent when that description is empty. A companion attribute, `gen_ai.tool.type`, has the value `function`.

Both attributes appear only on SDK spans, such as the `anthropic.custom_tool_use <tool>` span that the SDK emits when a tool runner runs a tool that the application defines. Tool spans emitted by the Claude API, such as the span for a server tool on the Messages API, have neither attribute. If he finds no description on a span, it either came from the API or the definition's description was empty.